Seventeen tools make up one legal connector for Claude, and seven of them deal with workflows, tasks and users. Workflows are covered by `list_workflows`, `get_workflow_schema` and `initiate_workflow`; tasks by `list_tasks` and `get_task`; and users by `list_users` and `get_current_user`. This is the Chamelio connector, which Chamelio lists on the Claude marketplace for in-house legal teams.